Every night, a car-wash chain runs a job that asks an assistant to total the day's sales by location. The script waits a fixed ten minutes and hopes the work is over. Some nights that is too long, and some nights too short.

The timer can go, because Claude Managed Agents (beta) signals completion itself. A session, meaning a running agent instance, emits a `session.status_idle` event when the agent has nothing more to do. In Python, branch on each event with `match event.type:` and `break` on that case. With `client` as an `Anthropic()` client and `session` already created:

```python
with client.beta.sessions.events.stream(session.id) as stream:
    client.beta.sessions.events.send(
        session.id,
        events=[
            {
                "type": "user.message",
                "content": [{"type": "text", "text": "Total today's sales by location"}],
            },
        ],
    )

    for event in stream:
        match event.type:
            case "session.status_idle":
                print("Agent finished.")
                break
```

The loop now ends on the agent's own signal.